Release notes for a mobile app framework are long bullet lists, and the upgrade assistant should point to exactly one bullet when it says something changed. Sentence boundaries mean little here, since a bullet can be a fragment or two sentences.

Custom content, one of three document types in the Claude API's citations feature, fits lists, transcripts, special formatting, and any need for more granular citations. The API adds no chunking, so each text block that the developer supplies is the smallest unit Claude can cite.

```json
{
  "type": "document",
  "source": {
    "type": "content",
    "content": [
      {"type": "text", "text": "Dark mode is now the default."},
      {"type": "text", "text": "Removed: legacy router. Use the new one."}
    ]
  },
  "citations": {"enabled": true}
}
```

Citations return with type `content_block_location` and block indices that start at 0. A `start_block_index` of 1 with an exclusive `end_block_index` of 2 identifies the second bullet.